**We're on Slack Enterprise Grid. Claude answers in our cross-workspace channel, but it ignores the repository and instructions configured for that channel. Did the setup get lost?**

The channel's own setup doesn't apply in this kind of channel. In a channel shared across workspaces inside your Enterprise Grid, Claude Tag responds under two conditions: every workspace in the channel belongs to your one Claude organization, and an admin hasn't turned Claude off for these channels. Even then, it works with only your organization's default access and settings, so a repository or instruction set up for that particular channel has no effect.

Claude posts a notice in the thread about this from time to time. This case is separate from Slack Connect channels, which are shared with another company.